**Decision guide: routing stakeholder questions about Claude Sonnet 5**

An engineering lead who owns a Claude Sonnet 5 integration receives questions from people with different jobs. Claude Sonnet 5 is a legacy model released June 30, 2026, and each kind of question about it has its own published home. First decide whether the question concerns this one model or the whole Claude lineup.

**Questions specific to Claude Sonnet 5**

- If a product manager asks how the model was evaluated for safety, or what was decided about deploying it, send the system card. Anthropic's system card for Claude Sonnet 5 addresses both topics and is found at https://www.anthropic.com/claude-sonnet-5-system-card.
- If a designer asks what Claude Sonnet 5 is told when people use it on claude.ai or in the Claude apps, send the system prompt, meaning the instructions in place on those products. Its text appears in the release notes at https://platform.claude.com/docs/en/release-notes/system-prompts/claude-sonnet-5.

**Questions that span models**

- If finance asks what a workload would cost with batching or caching, choose the Pricing page at https://platform.claude.com/docs/en/about-claude/pricing. It carries the full price list, and batch discounts and prompt caching rates are part of it. Claude Sonnet 5 and Claude Sonnet 5.6 share base prices of $2 input and $10 output per million tokens, yet their cache read prices differ, so a comparison needs the per-model rates.
- If a planner asks how long a model will stay available, choose "Model deprecations" at https://platform.claude.com/docs/en/about-claude/model-deprecations. Every Claude model's lifecycle status and retirement commitment is listed there. Claude Sonnet 5 is Active (legacy) and will retire not sooner than June 30, 2027.

A lifecycle question often leads to a migration discussion. Claude Sonnet 5 is still available, but teams should consider moving to Claude Sonnet 5.6, the current Sonnet model.